**Delta column on the close packet Payroll sheet**

Delta, on the Payroll sheet of the close packet workbook from the month-end-prep skill in Anthropic's small-business plugin, is the ledger amount minus (net pay + employer taxes). It is flagged when it is above 0.50. The ledger amount comes from the Ledger payroll expense column, which holds the month's payroll expense lines matched by date. The sheet is present only when a payroll connector is connected.